Inbound requests that worked on self-hosted Claude Managed Agents 0.16.0 or earlier can fail on the new release for two network reasons. In the first, a firewall or proxy matches on URL paths and has rules only for the older prefix, `/cma-onprem/`, while the upgraded software calls `/cma-server/`. In the second, which is specific to Kubernetes, the address given to the sandbox-managing dispatcher responds by redirecting. That address is the dispatcher's `ANTHROPIC_BASE_URL`, and the new dispatcher doesn't follow redirects.